Mean scores on a custom hillclimb results page exclude errored and truncated attempts. The page, an HTML file built beyond `report.html` for the round-by-round improvement of a Claude app against an eval, takes means per case over status-ok reps (repeated runs of a case) and then over cases. Attempts that errored or were truncated do not vanish from view: they are counted, and the count is placed beside the means.